**Claude Dashboards and Claude Motion compared**

Anthropic's two betas of October 8, 2026 serve different requests. Claude Dashboards answers a question about data with a dashboard, while Claude Motion turns material into an animated explainer.

| | Claude Dashboards | Claude Motion |
|---|---|---|
| What it works from | A data platform such as Amazon Redshift, BigQuery, ClickHouse, Databricks, or Snowflake, plus the user's other connectors, such as Salesforce | The user's text, charts, shapes, and images |
| How the result is made | The user asks a question in plain language and Claude builds the dashboard | The animation is written as code, without calling a video generation model |
| What happens afterward | Claude keeps the dashboard current as the data changes | Any word, number, or timing stays editable |

The last row shows two different kinds of change over time. A dashboard from Claude Dashboards follows its data: as the data moves, Claude brings the dashboard up to date. An animation from Claude Motion stays open to revision, and that openness follows from its being code.

Each product also has something concrete underneath its visuals. In Claude Dashboards, that is the query, which every chart shows so that a viewer can see what stands behind it. In Claude Motion, it is the code that animates the content.

Charts appear in both. Claude Dashboards builds charts from connected data in answer to a question, whereas Claude Motion takes a user's charts as one of the things it animates.